**Q: What's the fastest way to tell whether my Zoom OAuth setup is basically healthy?**

Run the three quick probes listed in the OAuth runbook of the partner-built Zoom plugin for Claude (anthropics/knowledge-work-plugins on GitHub):

1. The token endpoint returns JSON with `access_token`.
2. An API call to `/v2/users/me` succeeds with the bearer token.
3. The redirect callback receives a `code` and a valid `state`.

For the second probe, the runbook supplies a token health check, a GET request that sends the access token in the `Authorization` header:

```bash
curl -X GET "https://api.zoom.us/v2/users/me" \
  -H "Authorization: Bearer $ZOOM_ACCESS_TOKEN"
```

The runbook's copy/paste validation commands, this one included, are meant to verify the OAuth plumbing in under a minute.